The **Claude Code remote control** permission is one of two permissions that Remote Control needs in an Enterprise organization managing access with custom roles. The other is the cloud sessions permission. Remote Control connects claude.ai/code or the Claude mobile app to a local Claude Code session. If your roles lack either permission, you see "Remote Control is disabled by your organization's policy" while colleagues may use the feature normally. An Owner can check your roles and add what's missing at **Organization settings > Roles** (claude.ai/admin-settings/roles).